# Troubleshooting: 400, 401 and 403 from a Protected MCP Server

**Applies to:** Model Context Protocol (MCP) clients and servers on HTTP-based transports that implement the 2026-07-28 authorization specification. Servers MUST return the appropriate status code for an authorization error, so the code is the first clue.

**Symptom: 400 Bad Request.** The authorization request is malformed. Inspect how it was built.

**Symptom: 401 Unauthorized.** Either authorization is required or the token is invalid. An MCP server is an OAuth 2.1 resource server, and it MUST validate tokens under OAuth 2.1 Section 5.2, with failures handled under Section 5.3. Check whether the token has expired, since expired tokens MUST get 401. Check the audience too: under RFC 8707 Section 2 the server MUST verify that the token was issued specifically for it, so a token minted for a different server fails validation.

**Symptom: 403 Forbidden.** The scopes are invalid or the permissions are insufficient. When a client already holds a token but lacks scope for a runtime operation, the server SHOULD answer with 403 (RFC 6750 Section 3.1) and a challenge such as:

```http
HTTP/1.1 403 Forbidden
WWW-Authenticate: Bearer error="insufficient_scope",
                         scope="files:write",
                         resource_metadata="https://mcp.example.com/.well-known/oauth-protected-resource",
                         error_description="File write permission required for this operation"
```

Read the `Bearer` parameters in turn:

- `error="insufficient_scope"` names the kind of authorization failure.
- `scope` gives the minimum scopes the operation needs, separated by spaces when there are several, as in `scope="required_scope1 required_scope2"`.
- `resource_metadata` is the URI of the Protected Resource Metadata document, included for consistency with 401 responses.
- `error_description` is human-readable text and is optional, so it may be missing.

In the response above, the operation needs a token that carries `files:write`.